**We connect outside content to our Claude projects' knowledge bases. Can the Compliance API tell me when one of those connections is added, changed or removed?**

Yes. These connections are called sync sources, and `GET /v1/compliance/activities` tracks them with three activity types. `claude_project_sync_source_created` means a sync source was connected to a Claude project's knowledge base. `claude_project_sync_source_deleted` means one was disconnected from the knowledge base. `claude_project_sync_source_updated` means a sync source's configuration changed.

For example, this request lists disconnections:

```
GET /v1/compliance/activities?activity_types[]=claude_project_sync_source_deleted
```